**Q: Bumped Claude Fable 5.2 from `xhigh` to `max`. It got slower and pricier, and the scores barely moved. Bug?**

That's expected behavior. At `max` effort, Claude Fable 5.2 optimizes for capability without regard to token cost. It runs slower and costs more than at `xhigh`, and the gain is often small. Claude Mythos 5.2 behaves the same way.

Reserve `max` for two situations: measuring the model's ceiling, and the rare task where time and tokens don't matter. Your experiment was effectively the first case. You now know roughly where the ceiling sits for your workload, and since it's close to what `xhigh` delivers, there's little reason to pay for `max` in regular traffic.